A risk officer at an investment firm is drafting rules for a new AI rollout. Colleagues want freedom to experiment, while the firm handles sensitive financial data. She is looking for an organization that allowed both experimentation and clear limits.

Norwegian Bank Investment Management (NBIM), which manages Norway's sovereign wealth fund, did both during its Claude rollout. According to Anthropic's financial services guide to building autonomous AI agents, NBIM took a "learning by doing" approach: it encouraged employees to create projects and share best practices. At the same time it established clear principles in two areas, data confidentiality levels and security assessments, so that AI tools could be used safely with sensitive financial data. For the officer, the case shows hands-on learning and written principles introduced together, with the principles covering how confidential data is and how security is assessed.